**The `clear_at` field on a system message (beta)**

`clear_at` turns a `role: "system"` message in a Claude API conversation into a turn-scoped system message, a reminder meant for one turn:

```json
{
  "role": "system",
  "clear_at": "next_user_message",
  "content": "Summarize the diff before you continue."
}
```

The request needs the beta header `mid-conversation-system-clear-at-2026-08-21` and a model that accepts system messages. As soon as another user message follows, the API clears the reminder and Claude stops reading it. A user message that contains nothing except `tool_result` blocks triggers the clearing too.